A developer previews generated brochures in a browser driven by `claude-fable-5-1`. Some open from local files, and a staging site is reached through an address with a username and password in it. He assumed the addresses would be cleaned up before reaching the model, but the transcript shows them in full.

The beta browser toolset in Anthropic's Python and TypeScript SDKs doesn't parse these URLs. Claude reads each tab's URL, each download's URL and the URL that `navigate` returns as the driver wrote them. The SDK makes three changes only: it turns line breaks and other control characters into spaces, trims the ends, and cuts each URL at 4,096 characters.

A `data:` URL's contents, a `file:` URL's path, and a username or password in a URL therefore all reach Claude. To keep the staging password out, his driver has to remove it from the URLs it reports.